The retention period is one of two conditions for letting go of an old Enterprise Frontier Safeguards (EFS, beta) customer-owned Amazon S3 bucket. Whether you're moving to a new bucket or giving up your own bucket altogether, hold on to the old one, with Anthropic's access intact, until all its contents are past that period. The second condition is that **Storage destinations** in the Claude Console no longer lists the bucket. Even then, some objects remain in it.